The maintainer of an open-source project has a few shared foundation libraries and a thin file that wraps a vendor's development kit. While drawing the project for new contributors, he can't decide which color group these pieces belong in.

Anthropic's Playground plugin answers this in its code-map template, which guides interactive diagrams where each component is a node grouped into a layer. The light-theme palette has an SDK/Core layer covering core libraries and SDK wrappers, with node fill #f3e8ff (purple-100).

His libraries and the wrapper file match that description, so their nodes get `'#f3e8ff'` in the `color` field. The vendor's actual service is a separate matter: third-party services and APIs sit in the External layer, filled with #fbcfe8 (pink-200). The wrapper therefore appears in purple and the outside service it reaches appears in pink.